A contractor named Bashir is writing an export job for a tunnel's certificates and plans to loop over page 1, page 2 and page 3, as he does with other services.

The Claude API's List Tunnel Certificates endpoint works with cursors instead of page numbers. A cursor is an opaque string that is passed back unchanged. Each response has a `next_page` field holding the cursor for the following page, or null when there are no more results. The optional `page` query parameter takes a cursor from a previous `list_tunnel_certificates` response.

```bash
curl -G https://api.anthropic.com/v1/tunnels/$TUNNEL_ID/certificates \
    --data-urlencode "page=$NEXT_PAGE" \
    -H 'anthropic-version: 2026-10-21' \
    -H 'anthropic-beta: mcp-tunnels-2026-06-22' \
    -H "Authorization: Bearer $ANTHROPIC_API_KEY"
```

Bashir omits `page` on the first call and stops when `next_page` is null. The Tunnels API is in research preview, needs the beta header and may change without a deprecation period.